**Q: What does League mean by a "bet"?**

At League, a healthcare software company that uses Claude company-wide, a "bet" is a short project around an ambitious idea. CEO Dan Galperin told Anthropic that the company's whole R&D process now runs on them. A small team takes two or three weeks to build out an idea that League would previously have ruled out as taking too long. The team then comes back with a working prototype that League can put in front of the market. Galperin described the cycle as "insanely fast" and called League's ability to experiment and execute on those bets "phenomenal."